"Break the interaction into unique tasks" is Anthropic's instruction for the stage before building a customer support chatbot with Claude. A single customer interaction bundles several kinds of work, from question answering to information retrieval to taking action on requests. Listing every task that Claude should perform makes it possible to prompt for each one and evaluate each one. It also gives a good sense of the range of interactions that test cases must account for.